While wiring event data into an internal directory, a developer at a coffee roaster plans a translation table between the identifiers in events and those from the management endpoints.

No table is needed. Plugin, version and marketplace IDs in the plugin events of the Compliance API Activity Feed are the same IDs that the Claude Enterprise Plugins API returns. A plugin ID from an event can go straight into `GET /v1/organizations/plugins/{plugin_id}`.

The directory does need to tolerate a miss on marketplaces. An event can name a marketplace that the Plugins API does not list, for example a marketplace of plugins that Anthropic publishes. When the ID is absent from `GET /v1/organizations/plugin_marketplaces`, keep the event and display the raw ID. Two other exceptions: `plugin_installation_preference_updated` uses `name` and `marketplace_id`, and a scan event's `plugin_version` is not a version ID.